# Decision Guide: Does Your Claude API Integration Need a Batch Tool?

A batch tool is a meta-tool that you define yourself. Its single job is to hold several invocations of your other tools so that your code can unpack them and run them together. A Claude Cookbook recipe from March 5, 2025 presents it as a way to make batching explicit and to discourage sequential tool calling. Three questions settle whether to add one.

**Did you turn parallel tool use off?** The Claude API lets Claude call several tools in one assistant turn by default. That holds until `disable_parallel_tool_use` is set, so check your request for that setting first.

**Do all the calls you need already arrive in one turn?** Send a prompt that requires two tools and count the `tool_use` blocks, which are Claude's requests to run a tool. If they are all there, skip the batch tool. The pattern is optional, and it isn't needed in this case.

The recipe's own recorded run shows this outcome. `claude-sonnet-5-5` was asked "What's the weather and time in San Francisco?" twice. The first request offered only `get_weather` and `get_time`, and the second also offered the batch tool. Both times the model made the same two direct calls in a single turn:

```
Tool: get_weather({'location': 'San Francisco, CA'})
Tool: get_time({'location': 'San Francisco, CA'})
```

**Do your prompts produce one call, then another after the first result?** This sequential exchange is the situation the batch tool was designed for. Adding it gives Claude an opportunity to combine multiple calls into one, and your code takes on the work of unpacking and executing them.